A directory missing from Claude Code's missing-agent warning is a directory Claude Code didn't search, because the warning names only the places it looked. When you resume a session that used a custom agent, an untrusted original directory is skipped, leaving only the folder you resumed from. With the original workspace trusted, it is checked first and the resume folder second. Text such as `no agent by that name in /home/you/project` comes from this lookup, in the warning that the session's agent is "no longer available".